The Activity Feed of Anthropic's Compliance API authenticates with an Admin API key, the `sk-ant-admin...` key that organization admins create in the Claude Console. It falls outside the reach of an `org:admin` OAuth token. That token otherwise covers nearly all Admin API endpoints of a Console organization, OAuth-only ones included, so the Activity Feed is an exception to remember when choosing between the two credentials.